**My key comes from an `apiKeyHelper` script. If it prints a bad character, I expect Claude Code's request header check to flag it with a position, like it does for env vars. Correct?**

Not quite: the helper's output never gets as far as the request header check, which is the step that inspects header values for line breaks, NUL bytes, and characters above `U+00FF`. Claude Code validates what the `apiKeyHelper` command prints at the moment the script runs. Output that an HTTP header can't carry fails there, with the message `Your apiKeyHelper script is failing`. Run the configured command directly in your shell to see what it prints, and make it print only the key to stdout. Before v2.1.227, Claude Code sent whatever the command printed, after trimming surrounding whitespace.